**Q: Which models do background compaction on the Claude API itself? Mythos Preview too?**

Yes, Claude Mythos Preview is included, and the Claude API is the only platform that lists it for this feature. Background compaction (summarizing history while the conversation continues) is in beta on the Messages API and needs the `compact-2026-09-04` header. On the Claude API it supports 18 models:

- **Fable:** Claude Fable 5.2, Fable 5.1, Fable 5
- **Mythos:** Claude Mythos 5.2, Mythos 5.1, Mythos 5, Mythos Preview
- **Opus:** Claude Opus 5.6, Opus 5.5, Opus 5, Opus 4.8, Opus 4.7, Opus 4.6
- **Sonnet:** Claude Sonnet 5.6, Sonnet 5.5, Sonnet 5, Sonnet 4.6
- **Haiku:** Claude Haiku 5.5